**Does feedback need cleaning before it goes into Claude?**

*I've blocked out a day to tidy our feedback into neat columns first, since analysis tools choke on messy input. Anything specific Claude needs?*

You can skip that step. Claude handles messy data, so feedback doesn't have to be formatted into perfect columns before you upload it. Mixed formats are fine, as are incomplete fields, typos and handwritten notes that you have transcribed. Spend the day collecting more complete feedback instead of cleaning what you have: gather the NPS survey responses, interview transcripts, feedback forms and research notes that haven't been pulled together yet. Then upload them as they are, with the (+) button in the chat bar or by dragging them into the chat box area.